**Briefing: Ramp's CTO on how to adopt agents**

"Office Hours with Boris Cherny" is a series in which Cherny, the creator of Claude Code at Anthropic, talks with technical leaders about how their teams work with AI. One conversation, titled "Building for the model that doesn't exist yet," featured two people from Ramp: Chief Technology Officer Rahul Sengottuvelu and Staff Software Engineer Austin Ray. Cherny's last question asked what advice they had for other CTOs trying to figure out how to adopt agents, and Sengottuvelu answered it.

**His starting point.** Sengottuvelu granted that the present was already good. "We've made a lot of progress in the models today," he said. "We have great tools at our disposal."

**What he thought people overlook.** In his view, people pay less attention to the rate of change, that is, how much things have been changing over the last few years.

**What that attention shows.** Someone who watches the rate of change instead of the current snapshot, he said, begins to see "the pattern of rising intelligence and agency." He explained agency as the ability of models to do more things.

**What Ramp did about it.** According to Sengottuvelu, Ramp had tried to build for what comes 3 to 6 months down the line. He pointed to a timing risk: when a team is playing catch-up and building for what is available today, it might sometimes already be too late by the time the work ships.

**His summary.** He closed by saying that "paying attention to the scaling itself has been very helpful for us."